A developer at a travel agency sees his itinerary bot stop mid-conversation. The log blames a user, although nobody touched anything:

```text
Claude Code process aborted by user
```

Other runs show `Operation aborted`. In the TypeScript Agent SDK, the `for await` loop over `query()` throws either message as an `AbortError`, and both mean that the query was aborted. He has two causes to check.

The first is his own code. If it calls `abort()` on the `AbortController` passed as the `abortController` option, the loop throws one of these errors, so an unintended abort means finding where `abort()` is called.

The second is the async generator that supplies his prompt messages. If it throws, the same kind of error appears without the generator's own message. Wrapping the generator's body in `try`/`catch`, logging the error and rethrowing it reveals what to fix.